**What a mistyped server start command looks like during testing**

To test a local MCP server, a developer gives the MCP Inspector the command that starts it, such as `python path/to/server.py` in this line for a Python server:

```bash
npx @modelcontextprotocol/inspector python path/to/server.py
```

A typo in that start command leaves the developer with no result to read. The cause lies in the command itself, which is where to look. The symptom to recognize is two words from the Inspector and nothing more: "Connection closed".